Cost per deliverable rose by 75% in one measured search that climbed on quality alone, because an optimizer pursues only what it has been told to pursue. A team that wants a cheaper Claude app while holding quality must put cost in the objective. It does so by recording three tests in the plan sign-off: the held-out score stays near the incumbent's, the candidate beats a registered savings margin, and the predicted cause shows up in measurements. These are the adoption gates, named quality band, cost margin and mechanism.